`anthropic.TextBlock` is the content block type that carries Claude's text in the Claude API Go SDK, in its `Text` field. To reach it, a program ranges over `response.Content`, where `response` is the value returned by `client.Messages.New`, and applies a Go type switch to `block.AsAny()` for each block.

```go
for _, block := range response.Content {
    switch variant := block.AsAny().(type) {
    case anthropic.TextBlock:
        fmt.Println(variant.Text)
    }
}
```

Within that case branch, `variant.Text` is the string to print.